**Timeline: from capability checks to an HD video on the page**

This sequence traces one browser session in the Zoom Video SDK for Web, following the SDK reference in the partner-built Zoom plugin for Claude (anthropics/knowledge-work-plugins). `ZoomVideo` is the SDK object, and `client` is the client that it creates.

**First: test the environment.** The reference's HD detection flow opens with three checks: whether SharedArrayBuffer exists, the system requirements, and the feature requirements. The `.video` property of the system requirements result reports video compatibility.

```javascript
const sabAvailable = typeof SharedArrayBuffer === 'function';
const compatibility = ZoomVideo.checkSystemRequirements();
const features = ZoomVideo.checkFeatureRequirements();
```

**After joining: query the stream.** The fourth step of the flow waits until the client has joined the session. The application then calls `client.getMediaStream()` and runs five checks on the stream: `isSupportHDVideo()`, `getVideoMaxQuality()`, `getMaxRenderableVideos()`, `isSupportMultipleVideos()` and `isSupportVirtualBackground()`.

**Next: start the camera.** Calling `await stream.startVideo({ hd: true })` gives 720p. For 1080p Full HD, the call is `await stream.startVideo({ hd: true, fullHd: true })`. A plain `await stream.startVideo()` starts the camera without either option.

**Last: attach and display.** The older `renderVideo()` is deprecated in favor of `attachVideo()`, which takes a user ID and a quality and returns a VideoPlayer element. The reference's rendering example passes `VideoQuality.Video_360P`, while its HD example subscribes with `VideoQuality.Video_720P`. The application appends the returned element to its container:

```javascript
const videoElement = await stream.attachVideo(userId, VideoQuality.Video_720P);
document.getElementById('video-container').appendChild(videoElement);
```